Beatriz is a technical writer reorganizing a documentation repository with Claude Code in VS Code. Tired of approving each change, she reaches for the option on the permission prompt that lets all edits through. She assumes it covers rewriting files and nothing more.

That answer is broader than she thinks, since it also allows deletes. In VS Code, Claude Code 2.1.336 (December 3, 2026) changed the "allow all edits" answer on permission prompts to say so in its wording.

Beatriz should read the choice as permission for Claude to remove files as well as change them. If the reorganization is meant to drop outdated pages, "allow all edits" fits the job. If she wants to keep closer watch on what is removed, she should leave that answer unselected and respond to the prompts individually.